**My understanding is that Anthropic can only restrict or ban a whole organization on the Claude API. True?**

Not when you use user profiles. A user profile is a Claude Platform record for one end customer, and it has its own ID. When you send that ID on every request you make for the customer, Anthropic can tell their API traffic apart from your own usage and from the traffic of your other end customers. That separation lets a safety enforcement action, such as a restriction or a ban, apply to that one user profile instead of your whole organization. Send the ID on all of the customer's requests, then check that their requests actually carry it.